A nightly report agent for a restaurant chain ran to the end, but the reservations section came out empty. A manager had pasted a token with a missing character the week before, and the call that saved it had succeeded without complaint.

This matches how vaults work in Claude Managed Agents (beta, header `managed-agents-2026-04-01`). A vault holds an end user's credentials for third-party services, and each credential is stored exactly as supplied. No validation happens until session runtime. A bad value shows up then, as an authentication or downstream error. The error is emitted, but the session isn't blocked and keeps going.

The developer therefore can't treat a successful create call, or a finished session, as proof that the token works. The reporting code should watch for errors emitted during the session and ask the manager for a corrected token. Secret values can be updated on the existing credential.